A senior partner who reads her colleagues' portfolio reviews keeps asking the same question of each number: compared with what? The portfolio-rebalance-review skill in Anthropic's Claude for Financial Advisors plugin builds the answer into its output. It requires every drift, risk and concentration figure to carry its governing reference, the standard that the figure is measured against.

The reference is named once, in the form used by the review's Data Note, and then reused everywhere, including the rebalance rationale memo and the final output. Each figure is framed as within or outside that reference and never as good or bad, because the skill makes no suitability determination.

Some figures have nothing on file to be measured against. For those, the skill prescribes exact wording: "no stated reference on file". In the Executive Summary such a figure is never described as "typical" or "high".